# How to set up a Claude for Government tenant restriction on your proxy

A tenant restriction makes Claude for Government refuse requests from your network that authenticate as a tenant outside your allowlist. All of the work happens on your network appliance, which is your forward proxy or secure web gateway.

1. **Get your tenant ID.** Anthropic supplies it during onboarding. If you cannot find it, contact Anthropic support and request the tenant ID for your deployment.
2. **Check its format.** A tenant ID is `umb_` followed by a lowercase UUID with dashes. You may omit the `umb_` prefix in the header, but an uppercase or mixed-case UUID is rejected as invalid.
3. **Choose the hosts.** Scope the rule to the Claude for Government domains you were given during onboarding, and add your agency's own custom domain if you have one.
4. **Turn on TLS inspection for those hosts.** Claude for Government is served over HTTPS, so the appliance cannot add a header to the encrypted request without it.
5. **Remove, then set.** On every request to those hosts, strip any `Anthropic-Allowed-Tenant-Ids` header sent by the client, then set one header of that name to your allowlist:

```text
Anthropic-Allowed-Tenant-Ids: umb_00000000-0000-4000-8000-000000000000
```

No step follows inside Claude for Government, because there is nothing to enable there. The presence of the header is what activates the restriction. Plan your rollout around that: enforcement starts the moment the proxy begins injecting the header, and it covers only traffic that passes through that proxy.